**I assumed an idle timeout on a self-hosted worker closes the session for good. Is that right?**

It isn't. In Claude Managed Agents (beta), a self-hosted worker finishing with a session is different from the session ending. The worker lets go of a session in three cases:

* The session ends.
* You stop the session's work item, the queue entry that represents the session.
* The session stays idle for the worker's idle limit.

In the idle case the session remains open. Send it a new event, such as a user message, and a worker claims it again. That may be the same worker or a different one. Whichever it is downloads the session's memory stores afresh, since the local copies were removed when the earlier worker finished.